**Why isn't `message.content` a plain string in Ruby? I just want to print what Claude said.**

In the Anthropic Ruby SDK, `content` holds blocks, each with a type, so you loop over them and print the text ones. The type is compared against the symbol `:text`:

```ruby
anthropic = Anthropic::Client.new

message = anthropic.messages.create(
  max_tokens: 1024,
  messages: [{role: "user", content: "Name three rivers in Spain"}],
  model: Anthropic::Model::CLAUDE_OPUS_5_6
)

message.content.each do |block|
  puts block.text if block.type == :text
end
```

This basic Messages call to the Claude API passes `max_tokens`, `messages`, and `model`. The constant selects Claude Opus 5.6. If you prefer, pass the model as a symbol instead: `model: :"claude-opus-5-6"`.